Brokered sign-in, where the operating system's identity broker handles Microsoft Entra authentication for Claude Desktop on 3P, works only with commercial and Microsoft 365 GCC tenants for five features: Microsoft Foundry, LLM gateway, Amazon Bedrock, Workforce Identity, and managed MCP servers. For these, the app asks the broker to sign in at `login.microsoftonline.com`, while GCC High and DoD tenants sign in at `login.microsoftonline.us`. The local Microsoft 365 connector is exempt, since its `azureCloud` setting selects the host where it signs in.